The place where an encryption key is stored doesn't tell you how to attach it to an Anthropic workspace through Terraform. Steps differ among the Claude API, Claude Platform on AWS, and Claude Models on Google Cloud (Anthropic managed). Anthropic must be granted access to the key before any attachment. To pick the right steps, look at which platform is used by the provider block of your Anthropic Terraform provider configuration.